`inference.model_id_prefix` and `inference.model_id_overrides` both adapt model IDs to a cloud provider on a self-hosted Claude Managed Agents server, at different scopes. The prefix (`CMA_INFERENCE__MODEL_ID_PREFIX`) is one piece of text placed ahead of each model ID, and only `bedrock` supports it. The overrides are a map from a model ID to the exact ID that the provider expects, supported with `bedrock`, `vertex`, and `foundry`. For `foundry`, each mapped ID is a deployment name.